The Clutch.co listing in the Claude marketplace names five tools:

- `get_service_provider_reviews`
- `recommend_service_providers`
- `send_message_to_provider`
- `get_provider_info`
- `instant_vendor_quotes`

Clutch brings business-to-business service-provider discovery into Claude, and its listing describes the overall aim as helping users find agencies, get quotes, and hire a trusted company for a project.